The Claude API's memory tool (Claude 4 and later models) carries memory into a later conversation when two conditions hold. The later request must send the same `tools` entry, and the application's handler, which runs Claude's memory operations, must serve the same store. Continuity depends on the handler because memory lives entirely in the application. The entry to repeat is:

```json
{"type": "memory_20250818", "name": "memory"}
```